`{"type": "inline", "keys": [...]}` uploads an identity provider's key set as part of a Workload Identity Federation issuer, the Claude Platform resource that registers an OIDC provider. It is a value of the issuer's `jwks` field and is meant for providers that are not reachable from the public internet. A sibling value, `explicit_url`, does a different job: it points Anthropic directly at a JWKS endpoint, the URL where the provider's signing keys are served.

```
{"type": "inline", "keys": [...]}
{"type": "explicit_url", "url": "..."}
```